# Scaling Adoption: Phase 4 of a Claude Enterprise Deployment

A Claude Enterprise deployment has four phases: Technical Setup, Change Management & Launch, Enablement & Training, and Scaling Adoption. The fourth begins once the initial deployment is done. Its three aims are to widen usage, to build ownership inside the organization, and to show that Claude delivers sustained value across the company.

**Widening usage.** The first candidates for expansion are teams whose work fits Claude well and that have willing champions, meaning enthusiastic early adopters who help colleagues take up the tool. Each new team goes through a brief needs assessment that finds its high-value workflows. It then receives seats, with Claude Code included for developer teams, and onboarding tailored to its work. A local champion is appointed to drive adoption and to share early wins across the organization.

**Adding capabilities.** Advanced features are best released gradually, so that teams gain confidence without being overwhelmed. One natural order has four stages:

1. Core features: Projects, Artifacts and Connectors
2. Intelligence features: Enterprise Search and Research
3. Integrations: Claude Code and Skills
4. Automation: scheduled tasks and custom connectors

**Showing value.** Measurement in Phase 4 moves away from activity counts and toward business value, with attention on outcomes that matter to leadership. Two kinds of evidence come from two places. The Admin dashboards and API supply adoption data: active users, department penetration and feature usage. Periodic user surveys supply productivity data: hours saved and tasks augmented.